Mei, a frontend developer at an events agency, has a tunnel address for the Zoom App on her laptop. She is looking at the app's settings page and is unsure which boxes need the address and in what form.

The Debugging Guide in the Zoom plugin for Claude lays out the local development values. Mei opens her app in Zoom Marketplace (marketplace.zoom.us) and goes to the Feature tab. The address comes from ngrok, which supplies the HTTPS tunnel that Zoom Apps need.

Under Zoom App:
- Home URL: `https://xxxxx.ngrok.io`
- Share URL, which is optional: `https://xxxxx.ngrok.io`

Under OAuth Redirect URL:
- Redirect URL for OAuth: `https://xxxxx.ngrok.io/auth`
- Add Allow List: `https://xxxxx.ngrok.io`

Only the Redirect URL carries the `/auth` path. The other three fields take the ngrok URL as it is, including `https://`.